A furniture maker lost the original photos from last year's catalog, but he still has the finished catalog as a PDF. He wants the pictures back as separate files for his website. Anthropic's pdf skill, found at `skills/pdf/SKILL.md` in the anthropics/skills GitHub repository and written as instructions for Claude, extracts images with `pdfimages`, a command-line tool from poppler-utils:

```bash
pdfimages -j input.pdf output_prefix
```

This extracts all images from `input.pdf`. The last argument sets the start of each file name, and a number follows it: `output_prefix-000.jpg`, `output_prefix-001.jpg` and so on. Numbering begins at 000. Since a single run pulls out every image, he does not need to go through the catalog page by page. He runs the command once and sorts through the numbered `.jpg` files afterward.